**Q: I want one logging callback that works across several hook events. Which fields can I count on, and can I tell when a subagent made the tool call?**

Every hook input in the Claude Agent SDK carries three shared fields: `session_id`, `cwd` and `hook_event_name`. A general-purpose logger can read those on any event.

Hooks on tool calls also receive `agent_id` and `agent_type` when they fire inside a subagent. Those two depend on that condition, so read them as optional:

```python
async def log_event(input_data, tool_use_id, context):
    print(input_data["session_id"], input_data["cwd"], input_data["hook_event_name"])
    print(input_data.get("agent_id"), input_data.get("agent_type"))
    return {}
```

In this Python callback, the second line prints the subagent's details for tool calls made inside one.